**Q: What fields should I expect on each Bundle when I list Claude Tag Bundles?**

The example 200 response for the Claude API's beta List Bundles endpoint (`GET /v1/organizations/claude_tag/bundles`) shows seven fields on each Bundle in the `data` array: `id`, `created_at`, `description`, `display_name`, `instructions`, `type` and `updated_at`. Here is the example object, where most values are placeholders:

```json
{
  "id": "id",
  "created_at": "2019-12-27T18:11:19.117Z",
  "description": "description",
  "display_name": "display_name",
  "instructions": "instructions",
  "type": "bundle",
  "updated_at": "2019-12-27T18:11:19.117Z"
}
```

The `type` field carries the value `"bundle"`. Both timestamps, `created_at` and `updated_at`, are strings written like `2019-12-27T18:11:19.117Z`. The endpoint uses `created_at` to order the list, newest first.